Andre can get quicker Claude Code responses when he's typing in his terminal. When he tries the same thing in a cloud session, he's told that his organization has disabled it, which seems to contradict what he just saw.

The setting he wants is fast mode, which speeds up supported models at a higher per-token price. His company deploys managed settings, the organization-controlled configuration for Claude Code, that require per-session opt-in:

```json
{"fastModePerSessionOptIn": true}
```

When managed settings set this value, `/fast on` is refused everywhere except an interactive terminal session. The refusal reads "Fast mode has been disabled by your organization", the same wording shown when fast mode isn't enabled for the organization or is turned off with `fastMode: false`. Under this policy, Andre turns fast mode on from an interactive terminal session.